# On-call runbook: operating budgeted Claude Managed Agents sessions

Use this runbook when an alert fires for a session, which is one run of a hosted Claude Managed Agents agent. It assumes the session has a budget, whose amount is expressed in cents ("500" is $5).

**Alert: the client's loop exited.** Check the last event. If it was `session.status_idle`, read its `stop_reason`. A correct client breaks on any value except `requires_action`, and those values fall into two groups:

- A terminal reason. Close the alert as a session that has stopped.
- `budget_reached`. The loop ended, but this reason is not terminal, so do not file the session as over.

**Action for `budget_reached`.** Decide whether the work should continue. If so, change the budget or remove it. Those are the only two actions that resume the session.

**Question: how much was used?** Look at what the client captured from `span.model_request_end` events, which is where usage is reported. Consult those figures before choosing a new budget amount.

**Alert: no progress, and new messages have no effect.** Search the event history for a tool-use event with `evaluated_permission` equal to `ask` that never received a reply. Such a call stays paused indefinitely, so waiting longer will not clear it, and in the absence of async tools it holds up new messages too. Send the missing `user.tool_confirmation`, then open a bug against the client, which is supposed to reply as soon as each such event comes in.